**Q: Our pipeline has always forced a tool call to get predictable output. What replaces that on Claude Opus 5.6?**

Since the `tool_choice` types `any` and `tool` return a 400 error on Claude Opus 5.6, set the type to `auto` in your Messages API requests. Combine it with strict tool use (`strict: true` on a tool definition) or with structured outputs. Then tell the model in the prompt when the tool applies, for example "Use the get_weather tool."

This isn't a guarantee. Claude Opus 5.6 might not call the tool, so a response can arrive with no `tool_use` block. Code that assumed the block would always be present needs a branch to handle its absence.